**Q: We swap software pretty often. If a custom skill depends on a connector and we lose it, or never had one, how is the Small Business plugin's build-agent skill meant to handle that?**

With a fallback. A connector links Claude to one of your tools, and the gotchas file of Anthropic's build-agent skill warns that a skill requiring a connector the owner might lose access to breaks silently. It notes that small business owners change tools constantly. Its bad example is a skill that simply assumes the carrier portal connector exists.

The good example gives the owner a manual route to the same result:

```
No connector for your carrier portal. Forward me the monthly statement and
I'll do the rest — same output, one extra step.
```